A local newspaper's publishing system is PHP, and the night editor keeps asking for headline suggestions inside the article form. The site's developer wants to reach Claude through Composer, the way every other library in the project is managed.

The Anthropic PHP SDK for the Claude API is the Packagist package `anthropic-ai/sdk`, installed together with Guzzle in one command:

```bash
composer require "anthropic-ai/sdk" "guzzlehttp/guzzle:^7"
```

The request uses named arguments:

```php
<?php

require 'vendor/autoload.php';

use Anthropic\Client;
use Anthropic\Messages\Model;

$client = new Client();
$message = $client->messages->create(
    model: Model::CLAUDE_OPUS_5_6,
    maxTokens: 1024,
    messages: [['role' => 'user', 'content' => 'Suggest headlines for a story on the new footbridge.']],
);
print_r($message->content);
```

In PHP the token argument is written `maxTokens`, in camel case. `Model::CLAUDE_OPUS_5_6` selects Claude Opus 5.6, each message is an array with `role` and `content` keys, and the reply is read from `$message->content`.